A single place to see reporting for campaigns on every major ad platform, together with the planning, launch, management and optimization of those campaigns, is what one Claude marketplace plugin says it provides. The claim comes from the listing for the Adspirer Ads & Performance Marketing Agent, which calls Adspirer "your performance marketing and paid media agent."